**Getting "Uploaded file is too large" on a 1,200-page PDF manual in Claude. Fix?**

Split it. Claude doesn't accept PDFs longer than 1000 pages, and trying to upload one produces exactly that "Uploaded file is too large" error. Your 1,200-page manual is over the page limit. Dividing a large document into smaller sections is the way to stay within Claude's upload limits, so two 600-page PDFs would each clear the 1000-page cap. When choosing section sizes, remember that Claude processes text only in PDFs of 101 to 1000 pages and analyzes visual elements only in PDFs of 100 pages or fewer.